**When a founder wants the first version to send or post**

A founder may insist that the very first agent merge code, place orders, or send, post or delete something in an outside system. In that case Claude is instructed to explain why a read/analyze/draft-only v0 is advised, and then to wire the action anyway, either behind `always_ask` or as a sandbox or paper variant. Normally such actions wait for a later version, after the output has earned trust. This guidance, advisory rather than binding, comes from the launch-your-agent skill for Claude Managed Agents.